**Costing out Claude Fable 5.1 against other Claude models. Where's the complete price list, with batch and caching?**

Use the Claude Platform Pricing page at https://platform.claude.com/docs/en/about-claude/pricing. It holds the full price list for Claude models, including batch discounts and prompt caching rates.

For Claude Fable 5.1, per million tokens (MTok), input is $10 and output is $50. A 5-minute cache write costs $12.50, a 1-hour cache write costs $20, and a cache read costs $0.25. The Batch API takes 50% off input and output.

Look up each model's cache read rate individually, because it differs by model: 2.5% of the base input price on Claude Fable 5.1, 5% on Claude Opus 5.6, and 10% on models without a special rate.